**Endpoint-specific errors of Validate Plugin Marketplace Archive**

Validate Plugin Marketplace Archive (`POST /v1/organizations/plugin_marketplaces/validate_archive`) is the Claude API endpoint that checks whether a plugin marketplace, uploaded as a `.zip`, would synchronize into claude.ai. It defines two error codes of its own. `unsupported_charset` is returned with HTTP status 400, and `sandbox_egress_restricted` is returned with HTTP status 403. The endpoint belongs to the Plugins API, which is available to Claude Enterprise organizations only. Claude Platform (Claude Console) organizations and organizations with HIPAA readiness enabled cannot use it.